# One afternoon with a Google Cloud Storage bucket: an annotated log

This example follows an administrator who uses the Admin API to set up a Google Cloud Storage bucket as External Storage, the customer-owned storage option of Enterprise Frontier Safeguards (beta). Activation runs Anthropic's checks on the bucket, and attaching points a workspace at it.

**13:05, activate: 400, no `error.details.error_code`.** For Google Cloud Storage, this shape means Anthropic refused the region, the project number, or the bucket name. (For Amazon S3 the refused value would be the AWS account ID, bucket name, or region.) The administrator follows the response's `message`.

**13:30, activate: 400, `storage_verification_failed`.** This time a check failed. Each entry in `error.details.failed_checks` has a `message` stating what to do, and acting on them leads the administrator to apply the setup again. Had a `message` said to create new External Storage, the administrator would have activated the new one instead of this one.

**13:40 to 13:50, waiting.** After applying again, 10 minutes must pass before the request is resent.

**13:51, activate: 503, no `error.details.error_code`.** Anthropic couldn't run its check. The administrator tries again a few minutes later. Repeated 503s of this kind would be reported to the Anthropic account team.

**13:57, activate: success.**

**14:10, attach: 400, `storage_verification_failed`.** The request named the bucket in `transcripts_storage`, and `failed_checks` holds one object with `check` set to `transcripts_support`. On Google Cloud Storage this is fixable: the administrator does what the object's `message` says and sends the request again. An Amazon S3 bucket would differ, because resending doesn't help there and the `message` gives the reason.

**14:25, attach: success.**